**Q: How do I take a workspace off a federation rule in the Claude API? I have an Admin API key ready.**

The Admin API key won't work for this call. In the Claude API beta reference, the endpoint is Remove Federation Rule Workspace, and it takes both the rule's ID and the workspace's ID in the path:

```
DELETE /v1/organizations/federation_rules/{federation_rule_id}/workspaces/{workspace_id}
```

Authentication has to be an OAuth access token that carries the `org:admin` scope, and Admin API keys are not accepted. There are two ways to get such a token. You can log in from the command line with the scope named, or the token can come from a workload identity federation (WIF) rule.

```
ant auth login --scope org:admin
```